Gainsight (CS), according to its Claude marketplace listing, lets users ask Claude about data held in Gainsight CS using natural language. The listing names three kinds of information that can be queried this way: customer health scores, renewal timelines and product usage. The questions go through Claude, which the listing connects directly to Gainsight CS.